A nightly sync job at a media company logs "invite failed: 400" for several addresses, and the on-call engineer cannot tell a duplicate from a real problem. He has been retrying everything.

The Claude API's beta Create Invite endpoint, `POST /v1/organizations/invites`, names the specific failure in `error.details.error_code` in the response body. Seven codes come with HTTP status 400:

- `already_member`
- `cannot_invite_emails_with_unverified_domains`
- `email_domain_not_allowed`
- `invite_already_exists`
- `org_member_limit_exceeded`
- `rbac_group_grants_owner_access`
- `rbac_group_owner_access_unconfirmed`

One code, `sandbox_egress_restricted`, comes with HTTP status 403. The job should log and branch on this value rather than on the status alone. It also needs a default path, because the endpoint can return the API's general HTTP errors too.